**Q: I assumed Steerability was the end of "AI Capabilities and Limitations" on Claude Academy. Am I done after that?**

No, one more section follows. Steerability is the last of the four core topic sections (Next Token Prediction, Knowledge, Working Memory and Steerability), but the course continues with a section titled "Putting it all together and next steps". That closing section includes two lessons, "When Properties Collide" and then "Next Steps". In the course outline, "When Properties Collide" comes directly after "Try It Out: Steerability". Once you are past "Next Steps", the remaining items in "AI Capabilities and Limitations" are the Course Quiz and the completion badge.